A support tool often needs two things held steady at once: the information its answers come from and the layout they arrive in. One Claude prompt can do both. Supply the knowledge base first, which is retrieval grounding, and then define the reply structure, which is format specification. Anthropic's IT support example does so by following its entries with "Respond in this format:" and the template `<response><kb_entry>Knowledge base entry used</kb_entry><answer>Your response</answer></response>`, where the first inner tag names the entry used and the second contains the reply.